Audit and compliance documentation requests can call for diagrams of scope boundaries, flows of protected data, network topology, controls or ownership. The Lucid plugin in the Claude marketplace, which works with Lucidchart and Lucidspark, has a skill dedicated to such requests, described as producing evidence-based Lucid diagrams and supporting views. That skill's name is `lucid-audit-artifacts`.